**Keeping builds faithful to design patterns**

Marcus maintains the design system at a logistics company. During reviews he keeps finding pages that drift from the patterns his team set up in Figma: values that were guessed, layouts that were improvised, and parts that were redrawn. He asks whether the information already in the design could reach the build directly.

One feature of the Figma MCP server, available as the Figma connector in the Claude marketplace, is extracting design context from layers. It pulls three kinds of thing out of a design: variables, components and layouts. The connector's listing gives the purpose as ensuring that builds adhere to design patterns.

For Marcus's team, the method is to add the connector to Claude and have the server extract the variables, components and layouts from the relevant design, so that a page is built from what the designers defined.